`origin: { kind: 'human' }` marks a message as coming from a person in the Claude Agent SDK for TypeScript. Version 0.3.337 changed how auto mode treats it: a message sent with this origin is read together with the question from Claude that it answers. The origin should be set only on text that a person typed.

```ts
origin: { kind: 'human' }
```